Playwright, the iOS Simulator, and other tools that talk over XPC need their services made available inside Claude Code's macOS sandbox. Every service made available becomes a route out of the sandbox, since whatever it does on a command's behalf is unconfined. The extra XPC and Mach service names go in `sandbox.network.allowMachLookup`, which has no value by default.